A security reviewer has already read through the permissions on an agent's error-tracker login. Her next question is different: which operations can the agent actually call?

The sentry-autofix quickstart in anthropics/claude-quickstarts answers this with a second limit, separate from the OAuth scopes. Its Claude Managed Agents agent reaches Sentry through the Sentry MCP server and allowlists five of that server's tools:

- `get_sentry_resource`
- `find_organizations`
- `search_issues`
- `search_events`
- `analyze_issue_with_seer`

The scopes (`org:read`, `project:write`, `event:write`) belong to the token that `npm run sentry-login` stores in an Anthropic vault, while the allowlist belongs to the agent. She can check the agent's tools in `agents/issue-fixer/agent.yaml`, the file that is edited to change its model, prompt, or tools.